A member of a Team or Enterprise organization can't, by default, give a Claude Code artifact a public link that opens without sign-in. An artifact is a live web page published from a session to claude.ai. To allow such links, an Owner opens **Organization settings > Artifacts** in claude.ai and, beneath the **Artifacts** toggle, enables **External sharing**. One exception remains: where the organization uses customer-managed encryption keys (CMEK), public sharing of artifacts is unavailable to members.